Lena packages software for a university department and keeps a spreadsheet of which security sensor package each machine should have. She wants to compare it with what Claude's virtual machine (VM) says it received.

Both Claude Desktop EDR (endpoint detection and response) install events, completed and failed, can carry these attributes:

- `edr_vendor_id`: the vendor the VM says signed the package.
- `edr_vendor_verified`: whether the VM says a signature check backs that ID.
- `edr_package_sha256`: the SHA-256 of the VM's copy of the package.
- `edr_root_kind`: which of the VM's key lists matched the signature, `production` or `test`.

The completed event, `lam_vm_edr_extension_install_completed`, also carries `edr_signature_expires_epoch_s`, when the VM says the signature expires, in Unix seconds. Lena can match hashes and track expiry dates, remembering that these are the VM's claims and root in the VM can report anything.